The four-step pattern for adding tools to a Claude API application is modular. Its steps are to implement the tool function, define the schema, list that schema in the conversation loop (`run_conversation`), and give the tool a case in the router (`run_tool`). Each tool added this way plugs into the conversation flow and tool-handling logic that are already in place. As a result, the assistant's capabilities expand while the existing code keeps its structure. The pattern applies once that core infrastructure, meaning the loop and the router, has been built.